**Our gateway only understands `x-api-key`, and we use Claude through the Ruby AWS client**

*The lambda trick works on our regular client. Where do I plug it in for the AWS one?*

On each request. For Claude API version `2026-10-21`, the Ruby SDK sends the key as `Authorization: Bearer <key>`, and a middleware can move it back for a proxy or gateway that reads `x-api-key`:

```ruby
send_x_api_key = lambda do |req, nxt|
  next nxt.call(req) unless req.headers["authorization"] == "Bearer #{api_key}"
  nxt.call(req.with(headers: {**req.headers.except("authorization"), "x-api-key" => api_key}))
end
```

`Anthropic::Client.new` accepts this as `middleware: send_x_api_key`. The `Anthropic::AWSClient` constructor has no `middleware:` argument, so you hand the lambda over with every call you make, as `request_options: {middleware: send_x_api_key}`.